**What access do I need before I start connecting OneLogin to Claude?**

You need rights on both sides, plus a verified domain. On the Claude side, setting up OneLogin single sign-on (SSO) takes the Owner or Primary Owner role if your organization is on a Team or Enterprise plan, or the Admin role if it is a Console organization. A Console organization must also have a parent organization. On the OneLogin side, you need Super User access. Finally, your domain has to be verified in your Claude organization's settings already. If that hasn't happened yet, the Claude Help Center article "Set up single sign-on" covers the full path, domain verification included.